Every few tool calls, a real-estate comparables agent appends a hand-written note such as "you have about half your tokens left" to the conversation. Its developer wants a less fragile way to let Claude pace a long job. Task budgets, a beta feature of the Messages API, do this: Claude gets a token allowance for the whole agentic loop and sees a countdown injected server-side. The request needs two things: a `task_budget` object inside `output_config` and the beta header `task-budgets-2026-03-13`. In the Python SDK with Claude Opus 5.6:

```python
client = anthropic.Anthropic()

with client.beta.messages.stream(
    model="claude-opus-5-6",
    max_tokens=128000,
    output_config={"task_budget": {"type": "tokens", "total": 80000}},
    messages=[{"role": "user", "content": "Find comparable sales for this listing."}],
    betas=["task-budgets-2026-03-13"],
) as stream:
    response = stream.get_final_message()
```

The budget is advisory, and a `total` under 20,000 tokens returns a 400 error.